**Q: I assumed everyone could delete their Claude account themselves. Is that always true?**

Not always. Claude offers account deletion on the web at claude.ai and in Claude for iOS and Claude for Android, but in some scenarios you need to contact Anthropic's support team to have the account deleted. You can find out by checking your account settings, where it will be noted if this applies to you. If several of your accounts share one email address, tell the team which ones to delete. Deletion is permanent, so export any data you want to keep on web or desktop beforehand.